`defaultToAgentsView` is a Boolean global config key in Claude Code with a default of `false`. Set to `true`, it makes `claude` with no arguments open agent view instead of a new conversation, unless agent view is turned off. In `/config` it appears as **Open agents view by default**, again unless agent view is turned off. Store it in `~/.claude.json`, as Claude Code ignores it in `settings.json`.

```json
{
  "defaultToAgentsView": true
}
```